# Practice problems: tools that change how Claude Fable 5.1 works

Each problem describes an agent built on Claude Fable 5.1. Try it before reading the solution.

**Problem 1.** In a coding agent, the lead agent (the model that delegates) does nothing while its subagents (the helpers it delegates to) are running. What should change, and what result is realistic?

*Solution.* Stop forcing the lead to wait for each subagent. On coding tasks this brings down the average time to completion. Claude Fable 5.1 will often wait anyway, so some pauses will remain.

**Problem 2.** A developer makes the subagent launch tool return right away, as required for the lead to keep working. How does the subagent's output now reach the lead?

*Solution.* The harness passes it along afterward. Once the result is ready, it goes to the lead in a later `user` message.

**Problem 3.** A developer wants Claude Fable 5.1 to read the fine print in one corner of a dense chart and plans to write a crop tool. What should the tool return, and where is a working definition?

*Solution.* It should return the chosen region of the image, both cropped and enlarged, which lets the model examine that detail more deeply. The crop tool recipe at https://platform.claude.com/cookbook/multimodal-crop-tool contains a working definition.

**Problem 4.** Test-time compute is the computation spent while the model handles a request. What does the crop tool from Problem 3 do to it?

*Solution.* The tool scales it. When Claude Fable 5.1 has a tool that returns enlarged crops, test-time compute scales with image tokens, the tokens that images occupy in the model's input.